# How to Open and Work in a Connected Tool in Claude

These steps cover the expanded interactive connectors that Anthropic announced on November 10, 2026. Where a connector supports it, an interactive connector lets an outside tool open inside Claude so that you and Claude can work in it together.

1. **Check that the features have reached you.** At the announcement, they were rolling out on all plans, on the web and in the Claude desktop app, as part of the new Claude experience that brings chat and Cowork together. They show up after your account is updated with the new Claude or your organization turns it on.
2. **Connect a tool.** Find it in Claude's directory and connect it.
3. **Open it.** Launch the tool from your chat. No Claude prompt is needed to open a connected tool, and you can ask for Claude's help later from the same screen.
4. **Arrange your view.** The whole tool sits next to your conversation. When you need room, hide the chat or go full screen. Tools like Confluence or Notion give you the full editor, signed into your own account, in place of a limited preview.
5. **Ask for an edit.** Tell Claude what to change in the page, row or file you have open. You approve its actions just as you approve a connector's actions. Each change appears in the tool as Claude makes it, so you can keep working alongside.
6. **Pin your regulars.** Pin the tools you use most and arrange them with your artifacts. They are then one click away in the sidebar and the + menu.